"Path to 1.0" is the list of planned work in the Claude Code GitHub Action roadmap, the ROADMAP.md file of anthropics/claude-code-action. It contains eight items. Two are struck through: "Ability to see GitHub Action CI results" and "Support triggering @claude from bot users". The six without strikethrough are cross-repo support, the ability to modify workflow files, support for `workflow_dispatch` and `repository_dispatch` events, the ability to disable commit signing, better code review behavior, and customizable base prompts.